Uploaded files are not the only files counted for a member using Chat and Cowork unified, the mode that puts Cowork's features inside claude.ai chat. Images returned by Claude's tools during its work also qualify, a long block of text pasted into Chat usually registers as a single file, and files that Claude hands over in Chat are often included too. That last point separates the measure from `chat_metrics.distinct_files_uploaded_count`. Claude Enterprise organizations find it in List User Activity (`read:analytics` scope) as `chat_cowork_unified_metrics.chat.distinct_files_uploaded_count`, which can be null.